**Incremented `tunnel.tokenVersion`, ran a plain `helm upgrade`, and my MCP tunnel's token didn't rotate. What's missing?**

The force flag. With programmatic access (Workload Identity Federation), the setup component is what fetches the tunnel token, and on upgrades it re-runs only when forced. Rotation in Anthropic's Helm chart takes both pieces: a higher `tunnel.tokenVersion` in `values.yaml` and `--set setup.force=true`.

```bash
helm upgrade mcp-tunnel \
  oci://us-docker.pkg.dev/anthropic-public-registry/charts/mcp-tunnel \
  --version 2.1.0 \
  -n mcp-tunnel \
  -f values.yaml \
  --set setup.force=true
```

You have no API token to revoke afterward, because the setup component authenticates with Workload Identity Federation rather than with one. MCP tunnels on Claude Platform are in research preview.